**Quickest way to get Claude to sound right for my product? I don't have time to write a long persona.**

Give Claude a role in the system prompt, and a long persona isn't required to see an effect. For current Claude models (Claude 4.6 and later models, and Claude Haiku 4.5), setting a role there focuses Claude's behavior and tone for your use case, and even a single sentence makes a difference. A coding tool could use this line:

```text
You are a helpful coding assistant specializing in Python.
```

That sentence names the job (coding assistant) and the specialty (Python). Write the equivalent for your own product and place it in the system prompt.